Chidi works in a monorepo where each service folder has its own environment variables. His TypeScript agent moves between folders and keeps using the old values. When he adds a second repository partway through, the first test run fails because nothing is installed.

The Claude Agent SDK has a hook, meaning a callback run on an agent event, for each moment. `CwdChanged` fires when the working directory changes during a session, so it can reload environment variables per directory. `DirectoryAdded` fires when a working directory is added during a session, so it can install dependencies for a repository added mid-session.

Chidi registers his environment loader under `CwdChanged` and his install step under `DirectoryAdded` in the `hooks` object of `options`. Both events are TypeScript-only and aren't available in the Python SDK.